**zoom_events_vod_channels:read and zoom_events_vod_channels:read:admin**

`zoom_events_vod_channels:read` and `zoom_events_vod_channels:read:admin` are classic Zoom OAuth scopes for Zoom Events, and they share the description "View on-demand video channels". VOD in the names refers to on-demand video. The Zoom plugin's scopes reference in the anthropics/knowledge-work-plugins repository gives each the same three associated APIs: List channels, Get VOD channel details and List VOD channel videos.